Claude Enterprise's CMEK option (customer-managed encryption keys) puts conversation data under a key that the organization controls. That coverage takes in chat content together with skills and plugins, files attached to chats, and files attached to projects. Backups and snapshots inherit the key. Connector-provided skills carry two exceptions: Anthropic's cached lists of those skills and users' saved approvals for them remain encrypted with Anthropic's key.